On the project checklist of a theater-booking startup sits the item "get a certificate that Anthropic will trust." The developer linking the private seating server to claude.ai doesn't know whom to ask for one.

An MCP tunnel in Claude Enterprise, which connects a private Model Context Protocol (MCP) server as a custom connector, includes a component for this. In a typical install, `setup` creates the server certificate for the proxy, `mcp-proxy`, along with the certificate authority (CA) that signs it. It then uses a setup token to add the CA to the tunnel, which is how Anthropic verifies the proxy's certificate. Scheduled runs of `setup` renew the certificate.

The setup component relies on the tunnel certificate API, which is in beta, unless the startup brings its own certificates. Certificates expire, so their dates belong on the checklist.